**Handling the `budget_reached` stop reason**

`budget_reached` was introduced on August 7, 2026, together with session budgets in Claude Managed Agents. A budget is a hard cap on what a session spends. When the session reaches the cap, it pauses with this stop reason and starts no new model requests:

```
budget_reached
```

The pause is reversible. An application resumes the session by changing its budget or by removing the budget altogether.